Ravi, an accounting student, tends to start online courses and drift away near the end. This time he wants a clear finish line and something that marks the fact that he completed the work, not just a browser tab he eventually closes.

The Claude Academy course AI Fluency for students offers that kind of ending. Once a learner has finished the course, they have the opportunity to take a final assessment and earn a completion badge. The sequence for Ravi is straightforward: work through the lessons on applying the 4D Framework (Delegation, Description, Discernment, Diligence) to his studies and career planning, reach the last part, titled "Conclusion & badge," and then take the final assessment to earn the badge.